**Our homemade Claude client keeps growing**

*What began as twenty lines of HTTP code for the Claude API now has a to-do list: streaming, typed responses, timeouts. Would an official library cover these, or is it merely a thin wrapper?*

All three items are covered by Anthropic's official client SDKs. They support streaming, give you type-safe request and response handling, and manage request timeouts and connections. They also include retry logic and error handling, format requests, and handle authentication, sending the authentication, `anthropic-version` and `content-type` headers automatically. Switching would let you drop that to-do list along with much of the existing code. One exception carries over: if your Developer API key is scoped to the organization, you still pass `anthropic-workspace-id` yourself.